Taking one person off a Zoom Phone shared line group means sending `DELETE /phone/shared_line_groups/{slgId}/members/{memberId}`, an operation named `deleteAMemberSLG`. Without the member ID, a DELETE on `/phone/shared_line_groups/{slgId}/members` unassigns members from the group and is called `deleteMembersOfSLG`. A POST to that same members path does the reverse and adds members, under the operation ID `addMembersToSharedLineGroup`. The Phone endpoint inventory of the partner-built Zoom plugin in anthropics/knowledge-work-plugins records all three.